Comparing subscriptions by the Claude API credit they bring each month gives four outcomes. No credit at all applies to Free, Pro, and Enterprise, which are ineligible. A $100 USD credit points to Claude Max, while $200 USD points to Claude Ultra. A pooled credit of up to $500 USD belongs to Claude Team, a category that also covers the discounted Nonprofit and Scientists plans.